**Q: My company runs Claude through its own cloud setup, and I don't have a personal Claude account. How do I get past the sign-in screen in Excel?**

Claude for Microsoft 365, the Claude add-in for Excel, PowerPoint, Word, and Outlook, can connect through a third-party platform without an individual Claude account. Open the Office app and launch the Claude add-in. On the sign-in screen, select "Cloud provider or gateway". You then choose one of four connections: Gateway, Vertex, Bedrock, or Azure. The right choice depends on the connection path that your IT admin selected during deployment, so if you don't know which one applies, contact your IT team for the connection details.